# Troubleshooting: an uploaded skill is blocked or shows a caution banner

**Applies to:** Claude Enterprise organizations with **Skill and plugin security scanning** on.

**Symptom.** A user uploads or edits a third-party skill or plugin and then can't use it, or sees a warning before using it.

**Cause.** With scanning on, Claude examines each third-party skill and plugin that users upload or edit for malicious content before letting it run. Edits are covered as well as uploads. There are three possible results. An item that passes installs as usual. An item that may carry risk gets a caution banner and remains usable once the user acknowledges it. An item with malicious content is blocked.

**If you see the banner.** The item isn't blocked. Acknowledge the caution banner to keep using it.

**If the item is blocked.** The person who uploaded it normally can't override the block. The exceptions are uploaders who are an Owner, a Primary Owner, or whose role has the Libraries permission set to "Can manage."

**What an admin can check.** The "Inventory" tab in Organization settings > Plugins & skills lists skills and plugins that users created or shared, with their metadata, sharing status, and scan status. It doesn't display the contents of those items, so it tells you the scan status without showing what is in the files.

**When scanning isn't the explanation.** Organizations using customer-managed encryption keys (CMEK), zero data retention (ZDR), or HIPAA configurations don't have skill scanning available. In those organizations, a skill that won't work has some other cause.